Building a form without opening an admin screen is the purpose of one connector in the Claude marketplace. Design, construction, publishing, and analysis all take place as a conversation with Claude. The forms belong to Ninout, the platform that Ask One, CREATIVE SURVEY, and Fan Fan Fan run on, and the plugin that does this is Ninout's official connector, listed simply as Ninout.